Ines maintains a QA dashboard that starts test suites through `claude mcp serve`, the command that makes Claude Code an MCP server for other applications. The suites run in the background, and she wants to show testers the progress so far. The Bash or PowerShell result gives her what she needs: on Claude Code v2.1.295 or later, its JSON text includes `backgroundOutputPath`, the path of the command's output file.

She can read that file in two ways. Her client can open the file at that path directly, or it can pass the path as `file_path` to the server's `Read` tool.

The second route has a limit. `Read` with only `file_path` returns just the first page, or fails when the file exceeds the size limit. For long logs she also passes `offset` and `limit`, which work at any file size.